Some work in an Agent Skill for Claude carries more weight than the rest, and Anthropic's pre-sharing checklist singles out two kinds. One is the critical operation; batch operations, destructive changes and high-stakes work, for example, suit a workflow where a script checks Claude's plan before execution. The other is the task where quality is critical. The checklist pairs each with a safeguard: critical operations get validation or verification steps, and quality-critical tasks get feedback loops.